**Q: My understanding is that Claude for Manufacturing has only been verified on simple prismatic parts built from drawings, not threads or sheet metal. True?**

True. In the plugin's CAD adapter reference, `cad-adapter.md`, only prismatic features built from a drawing are verified for the create-from-scratch calls that step 7 of `rfq-to-quote` uses in Fusion.

Anything else, including threads, lofts and sheet metal, is unverified. Those features are not forbidden: the adapter tells Claude to build such a feature if it works and to say that it was not verified.

The input matters as well. Path A of `rfq-to-quote` uses the same calls with dimensions read from text specs instead of a drawing, and that has not been run.